The ChartMogul plugin in the Claude marketplace, which exposes ChartMogul's MCP server, includes a group of tools named after revenue metrics. They are `ARPA`, `ASP`, `CMRR`, `CMRR_movements`, `LTV`, `MRR_and_ARR` and `MRR_movements`. These seven belong to a longer tool list, and the plugin as a whole is described as a way to analyze subscribers, recurring revenue and churn.